**Q: I was told that Claude's Relativity plugin can only look up clients and matters in RelativityOne, and that setting up new ones has to happen somewhere else. Is that correct?**

No. The Relativity plugin in the Claude marketplace has tools for creating and editing as well as listing. For clients, the three tools are `relone_list_clients`, `relone_create_client` and `relone_edit_client`. Matters have a matching set of three: `relone_list_matters`, `relone_create_matter` and `relone_edit_matter`. That makes six tools for clients and matters out of the 24 on the plugin's listing. Standing up matters is also the first RelativityOne task that the listing names in its description of the plugin.